Downsizing to a smaller Claude model usually brings a shorter time to first token (TTFT), the wait before the first token, and a higher output speed. Neither guarantees a faster task on the Claude API. If the smaller model writes several times as many tokens, or needs more calls to finish, it can give that speed back. A faster model isn't automatically a faster task.